`max_tokens: 0` on a Claude API request yields no output, yet the request still reads the prompt cache, which keeps a 5-minute entry alive. In Anthropic's October 20, 2026 test, such a request went out 4 minutes after a 10,000-token system prompt was cached. It read the whole entry and wrote nothing. Four minutes later, at 8 minutes after the write, another request still read the whole entry. The models tested, three times each, were Claude Fable 5.1, Claude Opus 5.5, Claude Sonnet 5.5, and Claude Haiku 5.5.